**Code review: a Python cost helper for Claude Opus 4.6**

The pull request adds this helper, with prices in dollars per million tokens (MTok):

```python
INPUT_PRICE = 5.00
OUTPUT_PRICE = 25.00

def cache_read_price(base_input_price):
    return base_input_price * 0.10
```

**Base prices: approved.** Claude Opus 4.6 charges $5 / MTok for input and $25 / MTok for output. Please add a path for Batch API requests, which are discounted 50% on input and on output alike.

**Cache writes: missing.** Prompt caching bills writes separately from reads. On Claude Opus 4.6 a 5-minute cache write is $6.25 / MTok and a 1-hour cache write is $10 / MTok, so leaving them out understates the bill.

**Cache reads: change requested.** The function returns $0.50 for Claude Opus 4.6, which is right, since a read on this model is 10% of base input. It accepts any price, though, and the fraction varies by model. Passing in the $4 input price of Claude Opus 5.6 yields $0.40, double the $0.20 that its 5% rate gives. Key the fraction on the model:

```python
READ_FRACTION = {
    "Claude Fable 5.2": 0.025,
    "Claude Mythos 5.2": 0.025,
    "Claude Fable 5.1": 0.025,
    "Claude Mythos 5.1": 0.025,
    "Claude Opus 5.6": 0.05,
    "Claude Opus 5.5": 0.05,
    "Claude Sonnet 5.6": 0.05,
    "Claude Sonnet 5.5": 0.05,
}

def cache_read_price(model_name, base_input_price):
    return base_input_price * READ_FRACTION.get(model_name, 0.10)
```

The keys are display names for our report, not API model IDs. Models outside the table, Claude Opus 4.6 among them, fall through to 10%.